For a Linux kiosk in a library lobby, Priya is designing the settings screen and has to decide which boxes must be filled before the kiosk can join a video session. With the Zoom Video SDK for Linux, those details go into the `ZoomVideoSDKSessionContext` struct that is handed to `joinSession`. Three fields are required: `sessionName`, `userName`, and `token`, which is a JWT token. The fourth text field, `sessionPassword`, is optional. Priya therefore makes her program demand a session name, a user name and a token, and treats the password box as something staff may leave blank. The partner-built Zoom plugin's video-sdk skill documents these requirements in its Linux API reference.

```cpp
void join(IZoomVideoSDK* sdk, ZoomVideoSDKSessionContext& ctx,
          const zchar_t* session, const zchar_t* user, const zchar_t* jwt) {
    ctx.sessionName = session;  // Required
    ctx.userName = user;        // Required
    ctx.token = jwt;            // Required: JWT token
    sdk->joinSession(ctx);
}
```